**Can my code tell which address or range made Claude reject an IP allowlist update, without parsing message text?**

Yes, for three of the 400 errors. The IP allowlist endpoints of the Admin API (beta) put the code in `error.details.error_code`, with helper fields next to it in `error.details`:

| Code | Field | Fix |
| --- | --- | --- |
| `ip_allowlist_would_lock_out` | `current_ip` | Add a range that covers that address. |
| `ip_allowlist_duplicate_range` | `ip_range` | Keep one entry for that network. |
| `ip_allowlist_range_too_broad` | `ip_range` | Split that range into narrower ones. |

The lockout error occurs when the allowlist is on and the new list leaves out the address you're sending from. A duplicate means that two entries are the same network. Too broad means wider than `/8` for IPv4 or `/32` for IPv6.